**`updateMeetingSetting` in the Android bridge of Zoom's React Native Meeting SDK wrapper**

`updateMeetingSetting`, in the Android bridge of Zoom's React Native Meeting SDK wrapper, reads the language value with this call:

```
config.getString("language")
```

According to the troubleshooting notes of the partner-built Zoom plugin for Claude (anthropics/knowledge-work-plugins repository), the result is then split without robust null checks beforehand. The notes warn that passing a missing or invalid language can crash or throw, and they label the issue "Android bridge fragility".